**Keeping a distributed command's name from clashing**

A Claude Code slash command shipped in a plugin can conflict with a command from another plugin. One way to avoid that is to build a namespace into the name. The options are `/plugin-command` (prefixed with the plugin), `/category-command` (grouped by category) and `/verb-noun`. Of the three, the plugin-name prefix is the one chosen in the example template, because ownership is clearest and conflicts are least likely. This advice comes from the marketplace-considerations reference in plugin-dev's command-development skill, published in anthropics/claude-plugins-official.